Dependent tool calls, where one needs another to finish first, sometimes arrive together in a single Claude API response. An application can cope at execution time by running them in order, but it can also make such groupings less frequent through prompting. The change goes in the system prompt and reduces how often Claude places dependent calls in one parallel batch. The wording is: "Only batch tool calls that are independent of each other."